# Design Note: Coordinating a Laptop Session, a Cloud Session and CI in Claude Code

**Goal.** A Claude Code session on a laptop coordinates with a cloud session working on related code, and it also hears about CI results.

**Session to session.** Cross-session messaging carries text between the two separate sessions. Claude discovers the target with `ListAgents` and sends with `SendMessage`; the user never calls either tool. It requires v2.1.224 or later on macOS, Linux and WSL 2, or v2.1.234 or later on native Windows. Finding the cloud session requires the laptop session to be connected to Remote Control, which needs a claude.ai sign-in as its active authentication. An API key, Amazon Bedrock, Claude Platform on AWS, Google Cloud's Agent Platform and Microsoft Foundry don't support that.

**Inside one session.** Subagents and agent teams handle messaging within a single session or team, so they are not the link between laptop and cloud.

**CI results.** These are external events, so they arrive through Channels, the feature for pushing things like CI results or chat messages into a session. Cross-session messaging is for text that one session writes to another.

**Settings.** The related settings are `crossSessionInbound`, `isolatePeerMachines` and `dialogExpiry`. This design requires approval before a message leaves for a session beyond the laptop:

```json
{
  "isolatePeerMachines": true
}
```

**Expected interruptions.** The exchange may need a person to restart it in two cases:

1. A session's sending can pause after a long exchange. Its `SendMessage` result then begins `Not delivered: this session keeps answering other sessions`, and a prompt typed in that same session resumes sending.
2. Delivery can stop when a chain of replies grows long, for example in a chain like this one that includes a session beyond the current machine. A prompt typed in one of the chain's sessions continues the exchange.